Even after Anthropic enables legacy zero data retention (Legacy ZDR) on your Azure subscription, one question about Claude in Microsoft Foundry stays open and belongs with your Anthropic account team. Certain models require data to be retained for 30 days unless you qualify to run them with zero data retention, and the account team is who you ask about qualifying. Anthropic calls these models Covered Models.